**Checkable outputs and the savings they allow**

Checkable outputs are results that tests or a verifier can judge. On Claude Platform they make two savings possible. For high-volume work, try Claude Haiku 5.5 first; it is the lowest in cost of the newest models Anthropic measured. Separately, run tasks at `low` effort and re-run only the failures at `high`. In Anthropic's internal, directional tests, that second approach cost about 40% less than running everything at `high`, and the pass rate was the same.